A ski-resort chain runs its lift-ticket backend in Calgary and a second stack in central Canada. The developer adding a Claude-powered guest FAQ assumed that both Canadian regions offer the same routing choices, and they do not.

For the Messages API on Claude in Amazon Bedrock (`bedrock-mantle`), Global means dynamic routing across all available regions, and US is an inference profile that routes across multiple regions within that geography. `ca-central-1` (Canada Central) offers Global and US. `ca-west-1` (Calgary) offers Global only.

Elsewhere in the Americas, `us-east-1` (N. Virginia), `us-east-2` (Ohio), `us-west-1` (N. California), and `us-west-2` (Oregon) also offer both Global and US, while `sa-east-1` (São Paulo) is Global only. The Calgary stack therefore uses Global, and the central Canada stack can choose either type.